After a colleague edited the team's code review instructions on the server, Dana's agent app began reporting checksum mismatches. Her quick fix logs a warning and uses the file anyway.

That fix breaks a rule of the MCP Skills extension (`io.modelcontextprotocol/skills`), through which MCP servers serve skills (a `SKILL.md` file plus supporting files). A host, the application loading the skill, MUST NOT use content that fails verification. Dana's stored entry, the skill's metadata and file manifest, is stale, and the host recovers by refreshing it with `skills/get`:

```json
{
  "jsonrpc": "2.0",
  "id": 2,
  "method": "skills/get",
  "params": {
    "uri": "skill://code-review/SKILL.md"
  }
}
```

This request uses protocol revision `2026-07-28` or later and omits `_meta` for brevity. The refreshed entry arrives under `result.skill`. Because a file changed, any persisted approval is revoked and must be obtained again before loading.